Marta leads a small team that builds internal tools, and she has written a few simple Claude Code hooks, the scripts that run when an event such as a tool call occurs. She now wants them to report to the services her team already uses and to stop some risky actions. She wonders whether worked examples exist.

They do, in the plugin-dev plugin in the GitHub repository anthropics/claude-plugins-official. Its hook-development skill includes an advanced reference, `references/advanced.md`, with three patterns for integrating hooks with external systems: Slack notifications, database logging and metrics collection. The same file shows three security patterns: rate limiting, audit logging and secret detection. Each of the six is a short bash script that begins by reading the hook input with `input=$(cat)`, so Marta can pick the one nearest her goal and adapt it.